A wine-pairing app shows a "research limit reached" notice when Claude wants more lookups than the developer allows. The developer needs to know what signal to watch for.

On Claude's web search tool in the Messages API, the cap is `max_uses`, and the signal depends on who made the call. When Claude searches directly and goes past the cap, the `web_search_tool_result` block is an error with the code `max_uses_exceeded`. When the search comes from code execution, the code execution run ends with an error instead. That second route is dynamic filtering, in which Claude writes code that filters results before they enter the context window.

Code execution is the default caller on `web_search_20260209` and later, so on those versions checking only for `max_uses_exceeded` is not enough: the app should handle a failed code execution run too. Setting `allowed_callers: ["direct"]` keeps searches direct.